# An onboarding conversation about controlling MCP tools

*A new engineer and a teammate discuss an assistant that runs on `claude-sonnet-5-6` and uses the MCP connector, the Messages API beta feature for remote Model Context Protocol (MCP) servers.*

**New engineer:** Once a server is attached, does Claude use its tools on every turn?

**Teammate:** No, it calls a tool when the request maps to what that tool's description says it can do. The match can be explicit, like "search Jira for open bugs," or implicit, like "what's blocking the release?" while a Jira server is connected.

**New engineer:** What if a user is only curious about the product itself?

**Teammate:** General knowledge questions about a connected service get a direct answer with no tool call. With a Notion server attached, "how do Notion databases work?" stays tool-free, whereas "what's in my Projects database?" triggers the tool.

**New engineer:** Suppose we want it more eager, or more restrained.

**Teammate:** The system prompt steers how readily it calls MCP tools. Which tools are available at all is a separate setting. The connector lets us enable everything on a server, allowlist the tools we want, denylist the ones we don't, or give single tools custom settings.

**New engineer:** Do we configure that once?

**Teammate:** In the Messages API, we send `mcp_servers` and a matching `mcp_toolset` in `tools` with each request. Managed Agents works differently. There the MCP servers are declared on the agent, and each session brings credentials by referencing a vault, so the agent definition holds no secrets.